A developer at a property management company is connecting Claude to a work-order system. The client component is rejected as unauthorized, and he realizes that he may have pasted the wrong secret into the deployment.

For MCP tunnels in Claude Enterprise, the tunnel client logs `HTTP 401 Unauthorized`. He first checks the token's status on the tunnel's page, which an Owner opens from **Organization settings > Tunnels** in claude.ai. Then he replaces the connect token.

If what he stored was a setup token or another kind of key, one more job remains. That credential stays valid after he swaps it out, so it should be revoked. Revoking it cuts off anything else that uses it, though, so he checks for other uses first and revokes it afterward.